**`gcloud run deploy` for Claude apps gateway**

`gcloud run deploy claude-gateway` is the command the Google Cloud worked example uses to put Claude apps gateway on Cloud Run with internal-only ingress. The example targets customer-managed infrastructure and is not a supported production deployment, so adapt it to your environment. `PROJECT_ID`, `REGION` and `VPC` are shell variables for your project, region and network.

```bash
gcloud run deploy claude-gateway \
  --image="${REGION}-docker.pkg.dev/${PROJECT_ID}/claude-gateway/gateway:<version>" \
  --region="$REGION" \
  --service-account="claude-gateway@${PROJECT_ID}.iam.gserviceaccount.com" \
  --min-instances=1 \
  --max-instances=8 \
  --timeout=3600 \
  --ingress=internal \
  --network="$VPC" --subnet=cc-gateway-subnet --vpc-egress=private-ranges-only \
  --set-secrets=/etc/claude/gateway.yaml=gateway-config:latest,GATEWAY_JWT_SECRET=gateway-jwt-secret:latest,OIDC_CLIENT_SECRET=gateway-oidc-client-secret:latest,GATEWAY_POSTGRES_URL=gateway-postgres-url:latest \
  --no-invoker-iam-check
```